The genuine-constraints check is the first of three that Anthropic's article "Building multi-agent systems: When and how to use them" sets out for teams considering multiple coordinated agents. It asks whether a real constraint exists that a multi-agent design, in which several LLM instances work in separate conversation contexts, would solve. The article names three examples of such constraints: context limits, parallelization opportunities, and a need for specialization.